**Q: My understanding is that the time savings in IDC's Claude Code study went beyond just writing code. Have I got that right?**

You have. The IDC Business Value Solution Brief for Claude Code, sponsored by Anthropic, reported that the savings at the four U.S. organizations it studied were spread across the software development life cycle. Time was freed on tasks such as repetitive coding, design, debugging, and testing. Developers also spent less time on boilerplate, meaning routine, standard code. Repetitive coding was therefore one source of the saved time, with design, debugging, and testing named alongside it. Anthropic shared the findings on December 3, 2026.